`messages[0]` is off limits for a `role: "system"` message in a Claude API request. That role inside the `messages` array exists for operator instructions that arrive after a conversation has begun, on models and platforms that support them, so it cannot be the opening entry. The prompt that sets up the conversation from the start is sent in the top-level `system` field of the request instead.